To test in Python whether the grader approved an agent's artifact, a Claude Managed Agents (beta) client needs a fresh copy of the session and a comparison against `satisfied`. The fresh copy comes from `client.beta.sessions.retrieve(session.id)`, and the evaluations of each outcome (graded goal) are in `session.outcome_evaluations`:

```python
session = client.beta.sessions.retrieve(session.id)
for ev in session.outcome_evaluations:
    if ev.result == "satisfied":
        print(ev.outcome_id)
```

The printed `ev.outcome_id` looks like `outc_01a...` and identifies the outcome that met its rubric.